The first test of a car-wash loyalty assistant ends oddly: instead of an answer about frequent visitors, the response holds some Python and an unanswered request for data. The developer suspects a crash.

This is the normal pause in programmatic tool calling on the Claude API, which needs a supported model such as `claude-opus-5-6` and code execution tool version `code_execution_20260120` or later. When Claude's code calls a tool, the API stops and returns:

```json
{
  "role": "assistant",
  "content": [
    {
      "type": "server_tool_use",
      "id": "srvtoolu_abc123",
      "name": "code_execution",
      "input": { "code": "..." }
    },
    {
      "type": "tool_use",
      "id": "toolu_def456",
      "name": "query_database",
      "input": { "sql": "<sql>" },
      "caller": {
        "type": "code_execution_20260120",
        "tool_id": "srvtoolu_abc123"
      }
    }
  ],
  "container": {
    "id": "container_xyz789",
    "expires_at": "2026-01-20T14:30:00Z"
  },
  "stop_reason": "tool_use"
}
```

`input.code` holds the script, and `caller.tool_id` points to that block's `id`. The app runs the tool and sends the result with the container ID.